**Where the token script should live**

Hana, a desktop engineer at a publishing house, has a working script that prints a token for the company's inference provider. During testing it sat in her Downloads folder. Now she has to give it to two hundred editors who use Claude Desktop on 3P, and she needs to decide where to put it and how to tell the app about it.

Claude Desktop on 3P calls such a script a credential helper: an executable that prints an inference token to stdout. Hana should install it on every device, in a folder that only administrators can change, and set the `inferenceCredentialHelper` key to the helper's full path:

```json
{
  "inferenceCredentialHelper": "/opt/corp/bin/corp-cred-helper"
}
```

A configuration that also serves Windows devices can carry their separate path in `inferenceCredentialHelperWindows`.